**Measuring what custom helpers and skills cost in tokens**

Over a year, Mei's game studio added its own subagents, skills and a few plugins. She wants to see how many tokens each addition accounts for and where it came from.

`SDKContextUsage`, the structured `/context` report in the TypeScript Agent SDK (exported from v0.3.232), has two lists for this. The `agents` array covers each custom subagent definition with `agent_type`, `tokens` and a `source` such as `projectSettings`, `userSettings` or `plugin`. Built-in subagents aren't listed. The `skills` array covers each skill in the skill listing with `name`, `source`, `tokens` and, for plugin skills, `plugin_name`. It is absent when no skills contribute tokens, so Mei supplies a fallback:

```typescript
import type { SDKContextUsage } from "@anthropic-ai/claude-agent-sdk";

function audit(usage: SDKContextUsage) {
  for (const a of usage.agents) console.log(a.agent_type, a.source, a.tokens);
  for (const s of usage.skills ?? []) console.log(s.name, s.plugin_name, s.tokens);
}
```